`.claude/hillclimb/<flow>/_state.json` tells a `/claude-api build-eval` report which metric columns to draw for the Claude app flow named `<flow>`. Metric ids and their labels are declared there under `metrics`. A `label` should stay within 14 characters, because the legend of the full report viewer has limited width and cuts longer text off with an ellipsis. Qualifiers, units and definitions do not belong in the label; they are written in `metrics.md`.